The financial-statements skill in Anthropic's finance plugin gives presentation considerations for several income statement items. Stock-based compensation (SBC) is classified within the functional expense categories of R&D, S&M and G&A, with total SBC disclosed in the notes. Restructuring charges are presented separately if material, or included in operating expenses with note disclosure. Non-GAAP measures, which the skill says are common in earnings releases, are to be clearly labeled and reconciled to GAAP when they are presented.